**Trust and hostname commands, with expected output**

These two OpenSSL 3 commands give the trust and hostname results for a server certificate that you issued for a Claude Enterprise MCP tunnel:

```bash
openssl verify -CAfile ca.crt -no-CApath -no-CAstore -x509_strict -purpose sslserver \
  -auth_level 2 -verify_hostname docs.abc123.tunnel.anthropic.com tls.crt
openssl x509 -in tls.crt -noout -ext subjectAltName
```

Substitute one of your routes' hostnames for `docs.abc123.tunnel.anthropic.com`. The first must print `tls.crt: OK`. The second must list each route's hostname, or the wildcard for your tunnel domain, as a `DNS:` entry. A separate key comparison must also pass.